**Planning ticket: what has to exist in our Anthropic organization before a GCE workload can federate to Claude? We may want to script it later.**

Three resources are needed for Workload Identity Federation: a federation issuer (Google, in this case), an Anthropic service account, and a federation rule that binds your Google service account to the Anthropic one.

The quick route is the Claude Console. Open the Workload identity page at `platform.claude.com/keys/workload-identity`, click **Connect workload**, and pick the **Google Cloud** tile. The wizard takes you through registering the issuer, creating the service account and creating the rule. For scripting, the values you would enter in the wizard are the same ones you send to the Admin API. You need permission to create these three resource types in your organization.